"Most" is the key word in the rule about Claude Code cloud scheduled tasks: the Compliance API's remote session list omits most of their runs, not all of them. An export built by a Claude Enterprise organization should allow for some of these runs to arrive without counting on the rest. The runs that can come through are those that belong to a project in the new projects experience.